A real estate portal writes listing blurbs in Spanish and Italian with single requests to Claude, and next quarter it wants a longer-running agent that handles tenant correspondence in the same languages. The architect must pick a platform where both designs work beyond English.

Three platforms offer Claude's multilingual support through both the Messages API and Claude Managed Agents, for all models in each case:

- the Claude API
- Claude Platform on AWS
- Claude Models on Google Cloud (Anthropic managed)

On any of them, the blurb generator can call the Messages API and the correspondence agent can run on Managed Agents. Multilingual support is always on in both APIs, so neither workload needs a step to enable it. The similar names call for care: Amazon Bedrock and Claude Models on Google Cloud (Google managed) are separate offerings, and their multilingual availability is listed for the Messages API only.